A regional planning manager at a consumer goods company suspects that demand has moved differently in the north and the south over the past few years. He also wonders which data connects to the companies he tracks. Two core functions of the Carbon Arc MCP Server, as Carbon Arc lists them in the Claude marketplace, address these questions. The first is analyzing trends across different time periods and geographic regions, which suits his comparison of years and territories. The second is exploring relationships between entities and available data, which lets him see what data relates to a given entity, meaning a thing he wants to study. Carbon Arc describes the server as converting natural language questions into real-world signals by providing access to proprietary data, so he can ask both questions in everyday language.